# Checklist for a Claude Enterprise Owner adding an Azure Key Vault key

An Owner or Primary Owner adds a customer-managed encryption key (CMEK) to Claude Enterprise in claude.ai. This list covers the session from preparation to follow-up.

**Settle beforehand**

- The key will govern the organization as a whole, and a second key cannot be added.
- There is no undo. The key stays with the organization, cannot be replaced, and its deletion makes the protected data unrecoverable by Anthropic.
- Some features switch off or behave differently for all users once the key is in. Any experiment with CMEK belongs in a separate organization.
- The Azure administrator has supplied the vault URI, the key name, and the tenant ID.

**Add the key**

1. Go to **Organization settings**, open **Data and privacy**, and locate **Encryption keys**.
2. Click **Add key**, supply a **Display name**, and choose **Azure Key Vault**.
3. Tick the box confirming that you have read the CMEK documentation, and click **Continue**.
4. Compare the **Organization tag** in the dialog box with the tags on the key in Azure, and make sure the key has it.
5. Fill in **Vault URI**, **Key name**, and **Tenant ID**. Put nothing in **Client ID**.
6. Click **Add**.

Steps 4 through 6 match the key details dialog on Claude Platform.

**Read the result**

- Allow as long as 30 seconds for the check.
- **Encryption key configured.** means success, and **Done** closes the dialog.
- **The encryption key couldn't be added.** means failure. Find the cause and retry.

**Afterward**

- Protection applies to data written from that point forward.
- Users should be told which features changed.